Two objects need correcting when a web search or web fetch setting turns out to be invalid at run time in Claude Managed Agents: the idle session and the agent behind it. Updating the session's tools repairs that one session, while updating the agent carries the fix into new sessions. Because the session does not retry after its `session.error`, the application then sends it a new `user.message`.